A freelance web developer works on her Claude.ai plan through long afternoons and wants to know how close she is to her usage limit without leaving the terminal. She already has a small script that draws the status line in Claude Code.

Claude Code 2.1.80 added a `rate_limits` field to statusline scripts for displaying Claude.ai rate limit usage. The field covers two windows, one of 5 hours and one of 7 days, and they come with two values: `used_percentage`, the share of the limit consumed, and `resets_at`, when the window resets. Her script can read `rate_limits` and print those values for both windows, so the short-term and the weekly picture stay in view as she works.